**How should I brief Claude Tag on a risky change?**

*We have a config migration that would be painful to roll back. One-line Slack requests feel too thin for that.*

When a mistake would be costly to undo, give more detail, and write it as constraints. Name the rules the change has to respect, the checks that count as verification, and what the work must leave untouched:

```text
@Claude migrate the export config to the new schema. Hard rules: no behavior change, don't touch the billing module, and every old config key keeps working as an alias. Done means the full test suite passes, not only the export tests.
```

Constraints like these steer Claude without preventing an action. Enforce true prohibitions outside the conversation, with controls like repository permissions, branch protection rules and required checks.